**Ralph Loop and the Ralph Wiggum Technique**

Ralph Loop is a plugin in the Claude plugin marketplace built around a single idea, known as the Ralph Wiggum technique. Claude is placed in a while-true loop, a loop that keeps repeating, and is handed the same prompt on every pass until the task is complete. The plugin is meant for interactive, iterative development, in which the result is reached over several attempts.

The repetition comes from a stop hook. When the session tries to exit, the hook intercepts the exit and the plugin feeds the user's prompt back to Claude automatically. The prompt is unchanged from one iteration to the next, but the project is not reset: every file modification and the git history carry over.

That persistence is what makes the loop self-referential. According to the plugin's marketplace listing, Claude reads its own past work to inform improvements, and it can refine that work based on test failures and previous attempts. The listing calls the result autonomous improvement cycles and describes it as a feedback loop for autonomous problem-solving.

Although the technique is described as a while-true loop, a run has two defined endings. One is the completion promise, a piece of text set with the `--completion-promise` option: the loop stops when Claude outputs it. The other is the iteration limit, a number set with `--max-iterations`, which ends the loop once it is reached. Until one of these conditions is met, Ralph Loop keeps sending the same prompt back.